Sandboxes in a self-hosted Claude Managed Agents Kubernetes install trust a certificate served by the dispatcher, which gives each session its pod. You generate it with `openssl req -x509`, using an EC key on curve P-384 and a validity of 825 days. Its common name is `cma-dispatcher.cma.svc`, and its subject alternative names are `cma-dispatcher.cma.svc` and `cma-dispatcher.cma.svc.cluster.local`. The certificate lands in namespace `cma` twice: with its key in the TLS Secret `cma-dispatcher-tls`, and as `ca.crt` in the ConfigMap `cma-dispatcher-ca`. Afterward the local `tls.key` is removed.